**Some of my Code sessions vanished from the list in Claude Desktop. Recoverable?**

Claude Desktop has a feature for this, called Find missing sessions, which shipped in the week of December 14–18, 2026. Go to the page that lists all your Code sessions and use Find missing sessions there. It brings back sessions that disappeared from the list. Its stated scope is sessions on the computer you are using, so run it on the machine where those sessions live.